Approvals for project MCP servers, the Model Context Protocol servers defined in a project's `.mcp.json`, were changed in Claude Code 2.1.323 (November 12, 2026) to match the server's exact name. After that release, an approval entry written in another spelling of the name no longer counted for the server, and Claude Code asked for approval again.